**House rules for contributors: a PHP repository that uses Claude Managed Agents**

These rules cover code that calls the Managed Agents methods under `$client->beta` in the Anthropic PHP SDK.

**Rule 1: definitions are files.** Agents and environments are described in files kept under version control, and the Anthropic CLI command `ant apply` syncs them. This is the recommended route. Create them from PHP only when provisioning has to be programmatic.

**Rule 2: know which plane you are working in.** The control plane is the creating and updating of agents and environments, and it belongs to the `ant` CLI. The data plane is the running of sessions with a stored agent ID, and it belongs to our PHP code.

**Rule 3: no `agents->create` while serving a request.** An agent persists after it is made. Where in-code creation can't be avoided, call `$client->beta->agents->create` once in setup, save the ID it returns, and hand that ID to every `sessions->create` afterwards. A change that puts the create call in the request path is sent back.

**Rule 4: build the client without arguments.**

```php
use Anthropic\Client;

$client = new Client();
```

Written this way, the client takes its credentials from the environment. Use it on your own machine.

**Rule 5: justify any explicit key.** `new Client(apiKey: 'your-api-key')` is reserved for code that must inject a specific key. Say why in the change description, and never write a real key into the code as a literal.